**Who chooses the next step after a claims review**

After marketing copy has been reviewed, the choice of what to do next belongs to the lawyer. Claude's part is to present a decision tree of options fitted to that review's results, beginning from five defaults (draft the X, escalate, get more facts, watch and wait, something else) that may be changed. The tree follows `## Outputs` in the plugin's CLAUDE.md configuration file. This is the closing step of marketing-claims-review, a product-legal skill in Anthropic's claude-for-legal repository.